**Workflow-claim drift around Zoom Scribe**

The Scribe skill in the partner-built Zoom plugin for Claude (anthropics/knowledge-work-plugins) uses the term "Workflow-Claim Drift" for the way some Zoom AI Services and Scribe blog material describes the product. That material frames Scribe, Zoom's file/storage transcription service, inside broader voice-insights workflows: post-call summaries, ticket enrichment, compliance logging, searchable archives, customer-support QA pipelines, and sentiment or keyword-driven downstream analytics. The skill accepts these as valid architectural use cases. It adds that they do not expand the current documented Scribe endpoint surface.